**Migration step: move behavior control into the prompt**

Writing the desired behavior into the prompt is the recommended way to steer a Claude model once an application adopts Claude API version `2026-10-21`. The migration has a deletion step as well, since three request parameters are removed in that version and return a 400 error if they remain. Delete them from the request, then describe in the prompt how the model should respond. The parameters that prompting takes over from are `temperature`, `top_p` and `top_k`.